On the sprint board of an elevator maintenance scheduler sits a ticket: build storage and revocation for long-lived renewal credentials, so that AI agents can keep working past their first token's expiry. The estimate is three days.

That ticket can be closed if the agents come from Claude Managed Agents and use workload authorization grants, which are in beta and available by request. A grant is a short-lived JWT that identifies an agent and its organization, and the authorization server exchanges it for an access token. Refresh tokens have no role here, and the server shouldn't issue one. When a token needs renewing, Anthropic signs a new grant, and the token endpoint verifies it like the first one. The server's part in renewal is to always include `expires_in` in its response, so that Anthropic can renew the token before it expires.